An associate has only three rows of data for a slide and asks whether lining them up with tabs in a text box is good enough for something so small. The PowerPoint XML Reference, which belongs to the Pitch Agent's pitch-deck skill in the anthropics/financial-services repository, leaves no exception: "There is no acceptable use case for pipe/tab-separated tabular data in a pitch deck."

It gives three reasons against text-based "tables", meaning values separated by `|` characters or tabs instead of placed in cells. They cannot be edited by the recipient. They will misalign when fonts change. They signal amateur work.

The associate should therefore build an actual table object, even for three rows. The reference says to create new tables with python-pptx, which handles cell structure and relationships automatically, and then to verify the result, for example by testing `shape.has_table`.